Null summaries in tool-heavy Claude workflows can be prevented, though not in every setup. They arise when the model calls a tool in the middle of summarizing, which leaves the `compaction` block with `content: null`. Telling the model outright that tools are off limits during the summary avoids the problem. For threshold compaction, in beta on the Messages API, that wording goes in `instructions`. An application built on a message thread has no access to this remedy, since threads reject that setting.